Some Claude Desktop SSH sessions start even though the organization set `sshHostSandboxUnavailable` to `refuse`, the value meant to stop sessions on hosts where the policy's sandbox can't start. To identify the ones running with no confirmed sandbox, an administrator goes to the organization's collector, opens the sandbox events, and searches them for `refuse_set`.